A concert promoter limits fans to four seats each. His developer worries that a fan holding three seats could say "add two more," or that the assistant could fire off several additions at the same moment and slip past the limit.

Anthropic's commerce agents guide of September 2, 2026 notes that an agent will retry, rephrase, and parallelize in ways a human clicking a button never did. Its general rule is: "enforce every limit on the resulting state rather than the request, and serialize writes per session."

The cap is checked on the cart line as it would be after the write. Three plus two makes five, so that request can't stack past four even though two seats alone looks acceptable. Cart writes for one session are serialized, so parallel tool calls in a single turn can't combine to exceed the cap either.